An organization owner or tenant administrator in Claude for Government may want to know which members are close to a usage limit, or what effect a setting has. The place to raise such questions in the admin portal is the Ask Claude panel. Claude has read access there to parts of the deployment and no ability to modify it, so a question typed into the panel never alters a setting or anything else in the deployment.